**Questions and answers about the AWS API MCP Server**

*Which tools does the AWS API MCP Server provide?*

There are two, named `suggest_aws_commands` and `call_aws`. A tool, in the sense used for an MCP (Model Context Protocol) server, is a named function that the server makes available to an AI assistant. These two names make up the whole tool list shown for the server in the Claude marketplace.

*How much of AWS does it cover?*

According to its Claude marketplace listing, the server works across all AWS services. The listing says that it enables creation, updates and management throughout them, which means that an assistant is described as able to make new resources and change existing ones.

*How does an assistant act on AWS resources through it?*

The mechanism is AWS CLI commands, meaning commands for the AWS command-line interface. With the AWS API MCP Server in place, AI assistants use those commands to manage AWS resources.

*What role does the listing give the server?*

The phrase that the Claude marketplace listing uses is "a secure bridge." That characterization belongs to the listing, as does the statement that the bridge extends to every AWS service.

*Where can someone add it to Claude?*

The Claude marketplace on claude.com lists the server under the name AWS API MCP Server. Its page offers an "Add to Claude" link next to the description, and the page's address is https://claude.com/marketplace/plugins/aws-api-mcp-server.